Knowing when to stop revising a skill comes down to three signals. The user may say directly that they are happy. The review may come back with every feedback entry empty, indicating that everything looks good. Or further rounds may no longer be producing meaningful progress. Until one of these arrives, Claude continues to improve the skill, rerun the tests and wait for review. These end conditions close the iteration loop in Anthropic's skill-creator skill, which lives in the claude-plugins-official GitHub repository.